Words like "baseline", "reference" and "human" should be kept off the candidate responses that a grading model receives in a Claude Platform eval. If a developer compares a person's written answer with a model's answer, for instance, the judge prompt presents both without saying which came from the person. Hiding these identities protects the eval from label deference.